**How `compaction_control` works**

The `compaction_control` parameter of the Anthropic Python SDK (0.74.1 or later) runs a five-step cycle, as described in the Claude Cookbook recipe "Automatic context compaction" of November 24, 2025:

1. It monitors token usage per turn in the conversation.
2. When the threshold is exceeded, it injects a summary prompt as a user turn.
3. The model generates a summary.
4. The conversation history is cleared, and only the summary remains.
5. The task continues with that compressed context.